**Vault and credential removal during a session**

Vault or credential removal, by archiving or by deleting, pulls the secret from running Claude Managed Agents (beta) sessions with no restart needed. Allow for a delay before it takes effect. Removal has two gaps. The sessions keep running, so interrupt them as well with `user.interrupt`. Any token the agent already obtained using the secret also remains in the sandbox. When a key might have been exposed, rotate it at the service that issued it.